When a new coach joins his gym, Kwame wants the existing class timetable added to that coach's personal set of Zoom calendars, and taken out again when the coach leaves.

In the Zoom Calendar API that personal set is the user's own calendarList. The Calendar reference in the Zoom plugin for Claude (repository anthropics/knowledge-work-plugins) gives five operations for it:

```
GET    /calendars/users/{userIdentifier}/calendarList                ListcalendarList
POST   /calendars/users/{userIdentifier}/calendarList                InsertcalendarList
GET    /calendars/users/{userIdentifier}/calendarList/{calendarId}   GetcalendarList
PATCH  /calendars/users/{userIdentifier}/calendarList/{calendarId}   PatchcalendarList
DELETE /calendars/users/{userIdentifier}/calendarList/{calendarId}   DeletecalendarList
```

`InsertcalendarList` fits Kwame's first need because it inserts a calendar that already exists into the list. `ListcalendarList` shows which calendars the list holds. For one calendar in the list, identified by `calendarId`, `GetcalendarList` gets it, `PatchcalendarList` updates it and `DeletecalendarList` removes it from the user's calendarList, which covers the coach's departure.